**A Compliance API record says `product_surface` is `claude_tag`. Local or remote, and what will its ID look like?**

It is a remote session, so its ID starts with `cse_`. The Claude Enterprise Compliance API has two session families, and each has its own prefix. Local sessions, which run on users' machines, use `clls_`. Remote sessions, the cloud family, use `cse_` and carry one of three `product_surface` values: `cowork_remote`, `claude_tag`, or `claude_projects`. Coverage of `cowork_remote` is stable, while Claude Tag and the new projects experience are in beta. Note that plain `cowork` is a local value. For local session IDs, treat the string as opaque, because its format might change without notice.